**Q: I'm new to agents. Does Anthropic have a step-by-step path from "Claude calls one function" to a real agent, or do I have to piece it together?**

Anthropic's tutorial "Build a tool-using agent" covers that path for the Claude API. It builds a calendar-management agent in five concentric rings, and each ring adds exactly one concept to the ring before it. You begin with a single tool call, write the agentic loop by hand (the loop that keeps running tools and feeding results back to Claude), and finally replace your loop with the tool runner, an SDK abstraction.

Each ring is a complete program. You can copy any one of them into a fresh file and run it without code from the earlier rings. The example tool is `create_calendar_event`.